According to the README of a laundromat chain's complaint sorter, the app uses "the current Claude client," a phrase written some time ago. Before planning an upgrade, the on-call developer needs an actual version number.

For `anthropic`, the Python SDK for the Claude API, the answer comes from two places. The first is the declared requirement: the `anthropic` entry in manifests such as `pyproject.toml`, `requirements*.txt` or `Pipfile`. The second, when a project environment is available, is the release installed there:

```bash
python -c "import anthropic; print(anthropic.__version__)"
```

The manifest shows what the project asks for, and the command shows what that environment has. Without an environment, the declared requirement is what the developer reads. The result shapes the plan: a complaint sorter already on 1.x skips the dependency bump of the 0.x to 1.x upgrade and needs only a call-site cleanup.